When Claude Code seems to have a problem with its installation or environment, the diagnostic command is `/doctor`. To confirm which version, account, model and working directory are in use, run `/status`. If you decide to report the issue to Anthropic, note that session context is attached to the report, which you send with `/feedback` or its alias `/bug`.